`ban` is one of the `type` values for an enforcement action on a Claude Platform user profile. It means that Anthropic has stopped serving the end customer where the ban applies, with no plan to serve them there again. Bans carry no end date, and the end customer has no way to clear one. While a ban is open, the profile's `enforcement_status` reads `banned`. On Claude Platform on AWS, the enforcement fields don't always report actions.